The cache hit multiplier in Claude prompt caching is the fraction of base input price charged for retrieving stored prompt content, and it varies by model. Prices below are per million tokens.

- Claude Fable 5.2 and Claude Mythos 5.2: 0.025x, or $0.20.
- Claude Fable 5.1 and Claude Mythos 5.1: 0.025x, or $0.25.
- Claude Opus 5.6 and Claude Opus 5.5: 0.05x, or $0.20.
- Claude Sonnet 5.6 and Claude Sonnet 5.5: 0.05x, or $0.10.

Every other Claude model charges 0.1x its base input price for a hit.